**Q: I'm new to the Zoom Video SDK for Windows, and I assumed its chat is broadcast-only, with no way to remove a message once it's sent. Is that so?**

No on both counts. `IZoomVideoSDKChatHelper`, obtained from `getChatHelper()` on the `IZoomVideoSDK` object, handles private messages and deletion too. The Windows API reference in the partner-built Zoom plugin (`anthropics/knowledge-work-plugins`) gives it four methods. For sending, `sendChatToAll(message)` broadcasts and `sendChatToUser(user, message)` sends a private message to one user. For removal, `canChatMessageBeDeleted(msgId)` returns a `bool` that reports delete permission, and `deleteChatMessage(msgId)` deletes the message. Apart from that permission check, every method returns `ZoomVideoSDKErrors`.